**Our nightly C# job logs available Claude models, and I suspect the list is incomplete. What could cut it short?** *It awaits `client.Models.List()` and loops over `Items`.*

That loop stops at the end of a single page. In the Anthropic C# SDK, awaiting `client.Models.List()` gives you a page object, and its `Items` property holds only the models on that page. To reach every model, call `Paginate()` on the page and consume the result with `await foreach`:

```csharp
using System;
using Anthropic;

AnthropicClient client = new();

var page = await client.Models.List();
await foreach (var m in page.Paginate())
{
    Console.WriteLine(m);
}
```

Keep the first `await` as its own step, since `Paginate()` is called on the page object that it produces. A plain `foreach (var m in page.Items)` is fine only when one page is all you want.